**Q: `to_json()` or `to_dict()` on a Claude message object: what's the difference?**

Both are conversion helpers in the Anthropic Python SDK. The message returned by `client.messages.create(...)` is a Pydantic model (a typed Python object with attributes), and each helper turns it into something more portable.

```python
message = client.messages.create(...)
print(message.to_json())  # serialize the Pydantic model
print(message.to_dict())  # plain dict
```

`to_json()` serializes the model, which suits cases where the message is leaving your program as JSON, such as a log entry. `to_dict()` gives a plain Python dict, which suits code that keeps working with the data in Python and expects keys rather than attributes. With these two available, you don't have to copy fields out by hand.